After moving a parking-garage analytics tool from Azure hosting to Anthropic hosting so that Claude could run code, its developer assumes everything else on Claude Platform is now unlocked and starts filling the roadmap.

Changing the hosting option inside Claude in Microsoft Foundry does enable features such as code execution, and Foundry supports most Claude features. Some remain unsupported under both Hosted on Azure and Hosted on Anthropic, including:

- Message Batches API
- Models API
- Admin API
- Compliance API
- Claude Managed Agents
- Advisor tool

A roadmap item that depends on one of these cannot be built on a Foundry deployment of either kind. For any other feature, the developer can open that feature's page and read its **Availability** section, which states whether Foundry supports it and with which hosting option.